A Python data-analysis setup on Anthropic Cloud with restricted network access takes three settings in the beta Claude API: a `limited` network policy with its reachable domain, permission to use public package registries, and a `pip` list. The registry permission, `allow_package_managers`, is required to be `true` here since packages are listed. A Create Environment request combines them:

```bash
curl https://api.anthropic.com/v1/environments \
    -H 'Content-Type: application/json' \
    -H 'anthropic-version: 2026-10-21' \
    -H 'anthropic-beta: managed-agents-2026-04-01' \
    -H "Authorization: Bearer $ANTHROPIC_API_KEY" \
    -d '{"name": "python-data-analysis", "config": {"type": "cloud", "networking": {"type": "limited", "allow_package_managers": true, "allowed_hosts": ["api.example.com"]}, "packages": {"pip": ["pandas", "numpy"]}}}'
```